**Q: Experienced litigator here. If my state's pattern jury instruction differs from an element list in the claude-for-legal claim-chart skill, I go with the instruction, correct?**

Correct. The element templates of the claim-chart skill, in the litigation-legal plugin of Anthropic's claude-for-legal repository, state their own status plainly: "Templates are a baseline, not an authority. The controlling pattern instruction or statute always controls."

The templates name CACI in California, NYPJI in New York, a federal circuit's pattern charge and state-specific patterns as examples of such instructions. When one adds, drops or rewords an element, edit the list before mapping. Then record on the chart's `_elements` sheet the template used, the instruction or statute consulted, and any jurisdiction-specific modifications.